**Is "Claude Opus 5" the name of a family, or an actual model I can call? I also see 5.5 and 5.6 mentioned and I'm confused.**

Claude Opus 5 is a model in its own right, with the alias `claude-opus-5`. It is one of three Active models in the Opus 5 series on the Claude API:

| Model | Alias | Context window | Max output |
|---|---|---|---|
| Claude Opus 5.6 | `claude-opus-5-6` | 1M | 128K |
| Claude Opus 5.5 | `claude-opus-5-5` | 1M | 128K |
| Claude Opus 5 | `claude-opus-5` | 1M | 128K |

Each has its own alias, so send `claude-opus-5-6` when you want Claude Opus 5.6 and `claude-opus-5-5` when you want Claude Opus 5.5. The token limits are identical across all three.